# Decision guide: answering a Claude Code skeptic

Engineers are right to be cautious about new tools, so skepticism about Claude Code is to be expected. Arguing the general case is rarely the most effective reply. The Claude Code champion kit, written for the teammate who helps others adopt the tool, recommends three moves: acknowledge the concern, reframe it briefly, and propose one concrete demonstration on the person's own code. A single successful experience settles most concerns.

**If the colleague says "I am faster without it."** Concede that this is likely true for code they write routinely. Redirect to the work they tend to avoid, such as legacy files, unfamiliar services or test scaffolding, where Claude Code's leverage is highest. As evidence, time one tedious task with and without the tool and compare.

**If the colleague says "I do not trust AI to touch production code."** Agree that no change should land unread. Then introduce plan mode, reached by pressing Shift+Tab, in which Claude proposes its intended changes and modifies nothing until the user approves. Combined with normal diff review, it means nothing is applied that the engineer has not inspected, which is the standard for any pull request. Demonstrate plan mode on a real file.

**If the colleague says "We do not have time to learn another tool."** Explain that Claude Code is not a platform to learn. It is the "Code" tab in the Claude app, which they may already use, or a terminal command that takes about two minutes to install. Open the tab or run the install, then try one real bug. Be honest about the exit: if the first session returns no value, setting Claude Code aside is reasonable.